Anthropic's post "Agent identity in Claude Tag: a new access model for autonomous, team-wide AI" gave a figure for the growth of agent autonomy. It stated that the length of a task an AI agent can reliably complete on its own had been doubling roughly every four months. The post used this trend as part of its case that agents in Claude Tag, where Claude works in shared team channels, should not run on the permissions of an individual user.